Referring to a spreadsheet column by its content, as in "Look at the column with the event URL," survives a reshuffle that would break an instruction like "look at Column C." An Anthropic marketing team made that switch after its field events sheet was rearranged three times in six weeks. The prompt now begins each run by reading the header row and verifying which column holds what before writing anything. The change was made to Adam Ward's weekly sales digest, which runs on Claude Code.